**Q: Do people actually use Claude's voice mode for anything serious, or just for quick questions?**

According to Anthropic, usage moved beyond quick questions after it added hands-free conversation to Claude's voice mode earlier in 2026. The company reported that people began working through real business problems by talking out loud rather than typing, and that they did so across longer sessions. Anthropic gave this account in its July 23, 2026 announcement, which also brought Claude Opus and Claude Sonnet to voice mode. Before that date, voice mode ran only on Claude Haiku, a model Anthropic had picked for speed.